**We're a manufacturer just starting with AI, and I keep going back and forth on where to begin. What did TAMKO's CEO say the practical first step should be?**

Data. When Anthropic asked David Humphreys, Chairman and CEO of roofing manufacturer TAMKO Building Products, for the practical first step he would recommend, that was his one-word answer. His reason was that "AI is only as useful as what it can see." At TAMKO, acting on that view meant connecting Claude to SAP, Salesforce, plant sensor systems and SharePoint document libraries. His broader advice to other CEOs repeated the point: "connect your data first."